**Quiz with answers: predicting the rows of a Claude cost query**

The questions use this Python call to the cost endpoint (`GET /v1/organizations/analytics/cost`) of the beta Usage and Cost Analytics API.

```python
import anthropic

client = anthropic.Anthropic()

rows = client.beta.organization.analytics.cost.list(
    starting_at="2026-09-01T00:00:00Z",
    ending_at="2026-10-01T00:00:00Z",
    group_by=["model", "cost_type", "token_type"],
)
```

**1. How many rows does one model produce?**
Eight. Token cost takes five rows, one per token type, and `web_search`, `code_execution`, and `session_usage` take one row each.

**2. Which dimension is responsible for which split?**
`cost_type` fans a row out into its cost types: `tokens`, `web_search`, `code_execution`, and `session_usage`. `token_type` reaches only into the token cost and divides it by token type.

**3. Describe the row for cache reads on `claude-opus-5`.**
Its `group.model` is `"claude-opus-5"`, its `group.cost_type` is `"tokens"`, and its `group.token_type` is `"cache_read_input_tokens"`. The money is in `row.cost.amount`.

**4. How many of the five `group_by[]` slots has the call used?**
One, for `model`. The two cost-only dimensions aren't counted, so four more regular dimensions fit. Any dimension from the usage endpoint is a candidate, since both endpoints share dimensions, filters, and time buckets.

**5. What does `row.cost.requests` hold?**
It holds `null`, on every row. Grouping by either `cost_type` or `token_type` is enough to cause that.

**6. If `limit=10` is added, is a page of more than ten rows a bug?**
No. `limit` isn't applied to `cost_type` or `token_type`, so pages may run longer than the number requested.